The MCP Apps Working Group, which maintains the official extension for interactive user interfaces over the Model Context Protocol (MCP), sets success criteria for its work. One is that MCP Apps can run unmodified across multiple major hosts. Another is that MCP Apps is the standard UI layer of the agentic web. Both are measures of success that the group aims for.